**A colleague asked me where the ideas in the pK-12 AI Fluency workshop come from. Is there an academic source I can credit?**

Yes. The Train the Trainer kit in Claude Academy's "AI Fluency for pK-12: Train the Trainer" course is based on the AI Fluency Framework, which two professors developed. They are Prof. Rick Dakan of Ringling College of Art and Design and Prof. Joseph Feller of University College Cork. When you tell participants about the workshop's origins, credit Dakan and Feller for the framework itself. The copyright on the kit's materials belongs to Anthropic and the American Federation of Teachers.